# Briefing: what the skill-creator analyzer's benchmark notes contain

**Subject.** The skill-creator plugin in `anthropics/claude-plugins-official` includes an analyzer agent (`agents/analyzer.md`) that can be pointed at benchmark results. Its role there is to review every run and write freeform notes that help the user understand how a skill performs, with attention on patterns invisible in aggregate metrics alone.

**What it is given.** The prompt supplies `skill_path` for the skill under benchmark, `benchmark_data_path` for the in-progress benchmark.json holding all run results, and `output_path` for the destination of the notes. The notes are saved there as a JSON array of strings.

**Which resource figures it reads.** The metrics step covers three fields: `time_seconds`, `tokens` and `tool_calls`. From them the analyzer checks whether outlier runs are skewing the aggregates, whether resource usage varies a great deal, and whether the skill significantly lengthens execution time.

**What qualifies as a note.** Three conditions apply to each one. It must make a specific observation, it must be grounded in the data and not in speculation, and it must tell the user something the aggregate metrics do not. The guidelines add that a note should be clear about which evals, expectations or runs it refers to and should give context that helps interpret the numbers.

**Illustrative notes from the file.**

- "Token usage is 80% higher with skill, primarily due to script output parsing"
- "Skill adds 13s average execution time but improves pass rate by 50%"
- "All 3 without-skill runs for eval 1 produced empty output"

The last example names both the eval and the runs that it describes.